After a full handoff to a subagent ends, the remainder of the conversation needs to know what took place during it. The main agent is therefore informed of what happened at the moment control returns, while the subagent itself is not modified. That is how step 4 of the skill in Anthropic's single-agent-loop-kit treats a subagent whose verdict is `keep`, as opposed to one converted into a tool.